Retry logic in a grain co-op's price assistant fires only on HTTP error statuses. During busy harvest weeks, `claude-opus-5-6` sometimes answers without fresh prices, and the retry never triggers.

The assistant uses the web search tool through the Claude Messages API, and a failed search, such as one that hits a rate limit, does not change the HTTP status. The API still returns 200 and reports the failure in the body, inside the `web_search_tool_result` block:

```json
{
  "type": "web_search_tool_result",
  "tool_use_id": "srvtoolu_a93jad",
  "content": {
    "type": "web_search_tool_result_error",
    "error_code": "too_many_requests"
  }
}
```

The developer should inspect those blocks in every successful response. One different case does show up as a status: if an administrator has disabled web search in the Claude Console, a Messages API request that includes the tool fails with a 400 `invalid_request_error`.